A solutions architect is rehearsing a walkthrough for colleagues and needs to know what must be configured and left running before an agent can ask for access.

In the `openshell-policy` demo (anthropics/claude-quickstarts), `make openshell-settings` first configures the NVIDIA OpenShell gateway: proposals on, gateway auto-approval off, OCSF JSON on. After the images are built and enforcement is checked, three services each get a terminal:

```sh
make dispatcher
make reviewer
make audit
```

The dispatcher is the `../openshell` poller and `on-work.sh`, with `dispatcher/hook.sh` deciding each session's policy. The reviewer decides every rule an agent proposes: proof first, then the review mode. The audit service collects every sandbox's denied decisions and its allowed ones, the evidence used to promote or shrink grants. `make demo` then creates two Claude Managed Agents sessions with his own credentials, from `ant auth login` or `ANTHROPIC_API_KEY`.